"Contact your account team" is the second step in setting up Enterprise Frontier Safeguards (EFS) for customers on Claude Platform on AWS and Claude Models on Google Cloud (Anthropic managed), coming after the terms are accepted. In it, the company asks its Anthropic account team for the rest of the setup steps. The company begins those steps only once the team has confirmed that its organization can offer EFS to customers.